For a study plan to adjust to a law student's actual work, it needs a record of the sessions completed. In the law-student plugin of Anthropic's claude-for-legal repository on GitHub, whichever skill ran a session adds an entry once it ends, whether that was bar-prep-questions, flashcards, drill or irac. These entries accumulate under the key `session_history` in `study-plan.yaml`, and the plugin's study-plan skill reads them when it adapts the plan.